**Decision guide: constructing the Claude API client in TypeScript**

After `import Anthropic from "@anthropic-ai/sdk";` (the package installed by `npm install @anthropic-ai/sdk`), a developer decides how the client gets its credentials and, for some keys, which workspace it names. Two questions settle it.

*Can the credentials come from the environment?* If so, pass nothing:

```typescript
const client = new Anthropic();
```

This client resolves its credentials from `ANTHROPIC_API_KEY`, or from `ANTHROPIC_AUTH_TOKEN`, or from an `ant auth login` profile. A developer working on a laptop should reach for this version, since it keeps the key out of the code.

When the program has to inject one specific key, the constructor takes an `apiKey` option:

```typescript
const client = new Anthropic({ apiKey: "your-api-key" });
```

Reserve this form for that situation. It is not the default way to start a client, and the placeholder string is no invitation to paste a real key into a source file.

*Is the key scoped to one workspace?* For a key that is not, name the workspace in the `anthropic-workspace-id` header, set through the `defaultHeaders` option. The value is the workspace ID, which has the form `wrkspc_...`.

```typescript
const client = new Anthropic({ defaultHeaders: { "anthropic-workspace-id": "wrkspc_..." } });
```

| Situation | Constructor argument |
|---|---|
| Local development, credentials in the environment | none |
| A particular key has to be injected | `apiKey` |
| Key not scoped to one workspace | `defaultHeaders` with `anthropic-workspace-id` |